Claude Code Action, which runs Claude Code on GitHub, picks a branch according to where it was triggered. On an issue, it always creates a new branch for the work. On an open pull request, it always pushes directly to that PR's existing branch. On a closed pull request, it creates a new branch, since the original one is no longer active. The documentation calls this "Smart Branch Handling."